Anthropic's list of API deprecations covers all deprecations and supplies recommended replacements. It exists because the Claude lineup changes: as safer and more capable models launch, older ones are retired on a regular basis. Developers, including those who reach Claude through Claude Platform on AWS, can find it at https://platform.claude.com/docs/en/about-claude/model-deprecations when choosing a model to move to.